**Q: I'm new to admin work. Our directory syncs users into Claude through SCIM, and I'd like to see when accounts get added, changed or removed. Where does that show up?**

Those changes appear in the Compliance API activity feed, which you read with `GET /v1/compliance/activities`. Three activity types cover the lifecycle of a SCIM user:

- `scim_user_created` is recorded when a SCIM user is provisioned.
- `scim_user_updated` is recorded when a SCIM user is updated.
- `scim_user_deleted` is recorded when a SCIM user is deleted.

All three include a required `user_id` string, so you can group events by that value to follow one user over time. The `activity_types[]` query parameter narrows the feed to the types you want:

```
GET /v1/compliance/activities?activity_types[]=scim_user_created
```